**Repeated pauses within one turn**

A pause in programmatic tool calling is the point where Claude's code, running under code execution version `code_execution_20260120` or later, waits for your tool's output. A single turn on the Claude API can contain several of them. Once your result arrives, execution continues from the spot where it stopped. The response that follows takes one of two forms: it carries more programmatic `tool_use` blocks, meaning another pause, or it completes the code execution so that Claude can carry on with the turn.